Marcus, a QA tester, has just watched Claude Code write the first piece of a workshop agent. He distrusts code that nobody has run and is about to ask how to test it.

He doesn't need to ask. "Ship Your First Managed Agent", the Claude Managed Agents workshop in anthropics/cwc-workshops, includes a checker, run with the number of the part in place of `N`:

```
python check.py --part N
```

The script drives the live API and prints PASS or FAIL per part. The workshop's CLAUDE.md assumes that participants will not request the check, so it tells Claude Code always to run it itself, fix what fails and run it again until it passes.

Claude Code then explains its work in three short bullets: what changed, which Managed Agents concept it uses, and where to see it in the dashboard. The README says each check takes one to three minutes.